An agent running Claude Fable 5.1 through many tool calls may need its history summarized automatically as input tokens grow. On Microsoft Foundry, that pairing is listed under just one hosting variant. The Azure-hosted list for threshold compaction (beta, Messages API) contains no Fable or Mythos model at all, whereas versions 5.2, 5.1 and 5 of both families are listed on Microsoft Foundry (hosted on Anthropic).